**How long is the Claude Academy course for scientists, and do I get a badge at the end?**

AI Fluency for Scientists (beta) on Claude Academy has 40 lessons and takes about 3 hours in total. It awards no completion badge, so finishing it will not give you one to display. The course is a structured program that teaches you how to approach your scientific work in an AI-fluent way. It is currently labeled beta. If a badge is your main reason for enrolling, this course won't provide it; what it offers is the method for working with AI and the things you build in Claude along the way.